A freelance full-stack engineer works from a ticket queue and moves among three different technologies in a single day. He wants evidence that an AI coding tool can work from tickets and cope with a mixed set of tools.

Classmethod, a Japanese cloud integrator, reported using Claude Code, an AI coding tool with a command-line interface, in this way. In Anthropic's customer story the company said, "Claude Code handles GitHub ISSUES-based implementation and test descriptions." In other words, implementation work was based on GitHub Issues, and Claude Code also dealt with describing the tests.

This use supported Classmethod's full technology stack, which included Ruby on Rails, Next.js and Terraform. Those three are named as examples from the stack rather than as a complete list, so the engineer can compare them with his own mix.